Subtext, a session replay product that lets AI agents investigate real production sessions, includes privacy features that its Claude marketplace listing describes as "built for production." It gives agents precision tools to mask or exclude sensitive fields. It also offers agent-friendly DLP (data loss prevention) scanning tools over MCP, the Model Context Protocol.